**Reader question: inherited transcripts and a header with no detail**

*"An agency built our assistant on Claude Sonnet 5.5 under its own account and handed over the saved conversations. We replay them through the Messages API under our account, with the `thinking-binding-controls-2026-08-01` beta header and `prefix_mismatch_behavior` set to `"drop_block"`. Thinking blocks disappear, and the diagnosis header never says what changed. Are we paying for this?"*

Look first at the `reason` of each entry in the response's `input_transformations` array, which lists the affected blocks. Your situation matches `organization_binding_mismatch`. That reason is given when a block from Claude Fable 5.2, Claude Mythos 5.2, Opus 5.6, Sonnet 5.5+ or Claude Haiku 5.5 is sent by another account, and blocks that the agency's account created on Sonnet 5.5 qualify.

On cost, an entry of type `thinking_dropped` tells you that the block was removed from the request. You are not billed for it. The same holds when the reason is `prefix_binding_mismatch` or `model_binding_mismatch`.

The header you mention, `anthropic-thinking-prefix-mismatch`, is unpublished and may change or stop without notice. It describes the kind of edit, the pattern and the changed path only when your own organization created the block. For anyone else's block it states the bare fact of a mismatch, so the missing detail is expected here.

You may also see responses with no such header. Streaming can miss it, which is why `drop_block_probe.py`, the replay script for this check, may print no "why:" line in `--stream` mode. A proxy at a partner cloud may not pass it along. In either case you have lost an explanation, and the conversation may still be broken.